A platform engineer is reading request logs after a bad afternoon in which API calls from Claude Code kept failing. She wants a ceiling she can plan around: when a single call to the model fails again and again, how many requests can it produce before Claude Code gives up?

Claude Code 2.1.286 changed how failed API requests are retried, and the change gives her a firm number. One limit now covers a whole model call. With the default retry settings, a failing call sends at most 14 requests.

Two conditions matter when she compares this with her logs. The figure is counted per model call, not per session. It also holds only for the default retry settings, so she should confirm that her team's machines are on the defaults and on version 2.1.286 before relying on 14.